Mei administers Claude for a design agency that has connected cloud buckets of its own. She would like a timeline for each bucket showing when it was added, switched on, edited, wound down and removed, and she has been rebuilding it from old emails.

A bucket that an organization owns and registers is called External Storage, and the Claude API's Compliance API activity feed at `GET /v1/compliance/activities` tracks it with five activity types:

- `org_external_storage_created`
- `org_external_storage_activated`
- `org_external_storage_updated`
- `org_external_storage_draining`
- `org_external_storage_deleted`

All five include `external_storage_id`, a string with the tagged ID of the External Storage. Mei passes each type as an `activity_types[]` value, a filter that cannot be combined with `exclude_activity_types[]`. She then groups the results by `external_storage_id` and orders them by `created_at` where that optional field is present.